**What `userZAK` and `onBehalfToken` carry**

Authorizing a Windows app to join a Zoom meeting outside its account, required beginning March 2, 2026, means placing a token in JoinParam. Two of the available fields are `onBehalfToken`, which holds the On Behalf Token intended for specific use cases, and `userZAK`, which holds the Zoom Access Key, known as the ZAK token. These field names are given by the zoom-meeting-sdk-windows skill, which documents the Zoom Meeting SDK for Windows inside the Zoom plugin of anthropics/knowledge-work-plugins.